**The prompt that a name-based rule can't silence**

Samir's company connects Claude Code to an internal ticketing server, which supplies a routine called `triage`. He added the allow rule `Skill(triage)`, the pattern that worked for the team's local routines, and is still asked for approval each time Claude uses it.

The cause is where the routine comes from. It is a skill from an MCP (Model Context Protocol) server, and Claude Code doesn't let an `allow` rule for the skill's name skip the prompt for such a skill. The fix is to set a permission rule for the MCP server that provides the skill. Samir can remove `Skill(triage)` and write the rule for the ticketing server.

A related limit affects the same skills: Claude Code ignores the `allowed-tools` frontmatter field in a skill from an MCP server.